A person entering a civil matter without an attorney may need to know which claims are viable and what to do first. The Courtroom5 plugin for Claude addresses those two questions with a case intake assessment, which its marketplace listing says identifies viable claims and first steps. In Courtroom5's tool list this assessment is named `case_intake_assessment`.